**Making the change happen in the document itself**

Ingrid develops a document-management Model Context Protocol (MCP) server for an architecture studio. It includes an `edit_document` tool for editing documents. Colleagues asking Claude for reformatting forget to mention the tool, so she has pinned a reminder note in the team chat.

An MCP prompt, a pre-built set of instructions on the server, can carry that direction in its text. Claude Academy's example `format` prompt, written in Python with FastMCP, states the goal, supplies the document id, asks for headers, bullet points and tables as necessary, and names the tool:

```python
prompt = f"""
Your goal is to reformat a document to be written with markdown syntax.

The id of the document you need to reformat is:

{doc_id}

Add in headers, bullet points, tables, etc as necessary. Feel free to add in structure.
Use the 'edit_document' tool to edit the document.
"""
```

Ingrid can follow this pattern in her own prompt.